**Q: Our Claude centralized management enrollment is stuck. One org never responded, and the others got asked to approve a second time. Why?**

The repeat request comes from a change to the list of proposed parent organization admins. During enrollment in centralized management (in beta on Claude Enterprise plans), changing the proposed admins asks every child organization, meaning each individual Claude organization under your parent, to approve again.

For the silent organization, you can send a reminder to anyone who hasn't approved. If it still hasn't approved after seven days, an eligible admin of another organization may be able to approve on its behalf. Eligible admins are the Primary Owner of a Claude Enterprise or Team organization and the Admins of a Console organization. The last approval enrolls the parent, and that can't be undone.